**The `[1m]` variant of Opus 4.6 and Sonnet 4.6**

The `[1m]` variant is the only route by which Opus 4.6 and Sonnet 4.6 reach a 1 million token context window in Claude Code. Whether you can use it depends on your plan: some subscriptions include it for Opus 4.6, and other cases require usage credits. API and pay-as-you-go users have full access to the 1M variant of both models.

```text
/model claude-opus-4-6[1m]
```